The eval-audit-and-sweep skill in Anthropic's cwc-workshops repository covers two special outcomes when Claude states a sweep recommendation. If two cells, meaning two model and parameter combinations, are genuinely tied, Claude should say so and name the tiebreaker, which is usually latency or the user's cost sensitivity. If the cheapest model already hits the ceiling, Claude should say that explicitly. The skill describes this second result as the most actionable finding a sweep can produce.